One Linux box in a back room runs the containers that let Claude look up tank readings at a public aquarium. The developer who started them with Docker Compose assumed that everything would renew without help, as a colleague's Kubernetes install does.

The two deployment methods for a Claude Enterprise MCP tunnel differ on this point. In both, when the tunnel stack's setup component creates the certificates, the server certificate lasts 90 days. It identifies the aquarium's proxy to Anthropic, and requests fail if it expires. With Helm, the chart schedules renewal, which explains the colleague's experience. With Docker Compose, scheduling renewal is the developer's own task.

He needs that schedule in place before the first 90 days run out. Deployments that use their own certificates follow different upkeep.